**`skills` and `slash_commands` in the Claude Agent SDK init message**

`skills` and `slash_commands` are two lists in the system initialization message of a Claude Agent SDK session, in both TypeScript and Python. `skills` shows each plugin skill prefixed with its plugin's name. `slash_commands` applies that prefix to plugin commands and includes the plugin's skills as well. With a plugin named `my-plugin`, example values are:

```text
skills:         ["my-plugin:greet"]
slash_commands: ["compact", "context", "my-plugin:custom-command", "my-plugin:greet"]
```